**Q: I assumed a schema failure would strip every tool call from Claude's reply. Why is there still one in `content`?**

Only part of the list is removed. At `schema_enforcement_failed`, a stop reason on models later than Claude 5.5, the strict tool call (from a tool with `strict: true`) that doesn't match its schema is left out, along with every call after it. Calls that came earlier can stay, which explains the one you found.

Leave it unexecuted. The whole response should be discarded, and tools should run only when the stop reason is `tool_use`. In the Python and TypeScript SDKs, the tool runner doesn't run the calls that stay, though it has some exceptions to that behavior.